`run-analysis` is the subagent that handles analysis in `merchant_agent_sdk`, the Claude Agent SDK runtime of the merchant agent in anthropics/commerce-agents. It is active when `enable_analysis` is on, works over the read tools in a context of its own, and is not bound by the analysis budgets on the config. Two other features are not applied in this runtime: memory extraction, for which the host calls `toolset.memory`, and `thinking_mode`, since effort is passed as `options.effort`.